For a year, Hannah's observability team has fed Claude Code usage data straight from developer laptops into its own OpenTelemetry collector. The company is about to put a Claude apps gateway in front of its model provider, and she wants her dashboards to keep filling.

The change matters because sessions signed in to the gateway through `/login` send their OTLP/HTTP exports to the gateway instead of a locally set `OTEL_EXPORTER_OTLP_ENDPOINT`. An organization that already collects Claude Code telemetry directly has two ways to keep receiving it. Hannah can add her collector as a `forward_to` destination under `telemetry.forward_to`, and the gateway relays exports to it. Alternatively, she can name the collector as the endpoint in a gateway policy, which skips the relay.

She should do one of these before rollout, since the gateway discards any signal that has no destination configured.